The cold-start interview of Anthropic's legal-clinic plugin (claude-for-legal repository) gives the supervising attorney three ways to handle an upload request: paste the contents, share a file path, or say "skip for now." Uploads include the handbook, filing guides, local rules, intake forms, example case files, sample motions and sample client letters. When one is skipped, Claude flags the gap in the practice profile, the clinic's configuration, and notes that `/ramp`, `/draft` and `/client-letter` will be thinner or fall back to defaults.